**Claude Code IDE extensions, gateways and cloud providers under the BAA**

The Claude Code extensions for VS Code and JetBrains are available but not covered under Anthropic's Business Associate Agreement (BAA). Claude Code routed through an LLM gateway or a custom base URL has the same status. So does Claude Code through Amazon Bedrock, Google Cloud's Agent Platform or Microsoft Foundry. The Foundry case concerns Claude Code specifically: the Claude API through Microsoft Foundry is eligible under the BAA with the HIPAA configuration enabled.